**I removed three people from our Claude Team plan. Where's the credit, and why is the bill the same?**

There won't be a credit. On a Claude Team plan purchased directly on the web, removing a member generates neither an invoice nor a credit, and it doesn't reduce what you pay. It frees the seat, which stays on your plan and can be assigned to someone else.

Billing follows seats: you're charged for the seats on the plan at the start of each billing cycle. To bring the next invoice down, an owner has to reduce the plan's total seat allocation before the plan renews. If you remove the three people but leave the allocation unchanged, the renewal still charges for those three seats.